Halima administers her company's Anthropic organization and keeps a Rust housekeeping tool for it. One step in the tool deletes old Admin API keys. She upgrades the library, and that step no longer has anything to call.

This is expected. Version 0.4.0 of the Anthropic SDK for Rust, released on 2026-12-21, removed the endpoint that deletes Admin API keys. Code that relied on it has to drop that call when it moves to 0.4.0, so Halima takes the deletion step out of her tool.

While she is in the project, a colleague from the training team asks whether the same tool could deal with Academy sign-ups. The timing suits the request, because version 0.4.0 also added support for Academy enrollments to the Rust SDK. The one upgrade on Halima's list brings both the removal and the addition.